Why would Claude be cautious about a command that the developer wrote? The answer can be the command's location. By training, Claude regards instructions in one particular place as possibly coming from an untrusted third party, and that place is a tool result: the content of the `tool_result` block that a Claude API application sends after running a tool. That location is meant for the tool's data, and the developer's directions belong elsewhere in the conversation.